`read:org_audit` and the group scopes (`read:rbac_groups` and `write:rbac_groups`) can be placed on API keys by primary owners of Claude Enterprise child organizations. This applies under centralized management, in beta on Enterprise plans, where child organizations sit beneath a company's parent organization. The primary owner creates such a key for their own organization, but it still reaches all of the parent's groups.